# Organization policy error for cloud provider users of Code Mode

People who run Claude Code on a cloud provider, without an Enterprise Admin Console sign-in, have their own way past `couldn't read your organization's settings or policy`. That reason explains why Code Mode, the experimental feature in which Claude writes JavaScript that makes tool calls, isn't available. The approach has a cost: saved MCP server logins and plugin secrets get deleted. To take it, unset `ANTHROPIC_API_KEY`, run `claude auth logout`, and open a new session.